What Claude can do with a credential and what your API calls can change about that credential are two separate questions in Claude Tag. A developer auditing a Bundle through the beta Claude Tag API, which is offered only to Claude Enterprise organizations, might look for a flag that describes Claude's permissions and settle on `read_only`. That field answers only the second question: whether the API is able to modify the credential.